**Using Covered Models under Legacy ZDR without accepting EFS terms**

An approved company on Claude Platform may want one thing only: to call supported Covered Models (models that require data retention) from organizations that already have Legacy zero data retention. Accepting the Enterprise Frontier Safeguards terms isn't necessary for that. What matters is that the organization is eligible, which includes having HIPAA readiness off, and is marked **Internal use**. It then gets the data retention exemption, with or without the terms of the beta EFS program.